A junior attorney on a buyer's legal team is handed a mixed pile of the target's paperwork: office leases, loan documents, software licences and staff agreements. She needs a consistent way to label each one so the team can sort the pile.

The `agreement_type` column does this in the "M&A Diligence — Standard" schema, which the tabular-review skill of the corporate-legal plugin provides in Anthropic's claude-for-legal repository. It is a `classify` column, so each contract is labelled from a fixed list of 14 options.

```yaml
- id: agreement_type
  label: "Agreement Type"
  type: classify
  options: [msa, purchase_order, license_in, license_out, lease, services, supply, distribution, nda, joint_venture, loan, guaranty, employment, other]
  prompt: "What kind of agreement is this?"
```

The list keeps `license_in` and `license_out` as separate values, and `other` is available for documents that match none of the named kinds.